`Files.newInputStream(Paths.get(...))`, from `java.nio.file`, opens a local file as a stream that the Anthropic Java SDK can upload to the Claude API. The stream goes into `value(...)` on the builder of `MultipartField`, the SDK class through which methods accept files. For a PDF, `contentType("application/pdf")` states the content type. The finished field is passed to `FileUploadParams`.

```java
FileUploadParams params = FileUploadParams.builder()
    .file(
        MultipartField.<InputStream>builder()
            .value(Files.newInputStream(Paths.get("/path/to/file.pdf")))
            .contentType("application/pdf")
            .build()
    )
    .build();

FileMetadata fileMetadata = client.files().upload(params);
```